**What's the widest net I can cast for Claude SDK errors, and what slips through it?**

In Python and TypeScript, the widest class is `APIError`. It handles error responses, error events in a stream, client timeouts, and connection failures that happen before a response arrives. One thing escapes it: a connection that drops in mid-stream. In Python, add `httpx2.TransportError` for that. In TypeScript, add `AnthropicError` when using `client.messages.stream()`, or the runtime's own error, such as `TypeError`, with `stream: true`.

C# has a bigger gap. Its catch-all, `AnthropicException`, misses the dropped stream and also the client timeout. Cover those with .NET's `IOException` (`System.IO`) and `TaskCanceledException` (`System.Threading.Tasks`) respectively.